Treating every error as the end of a Claude Managed Agents session can cut a Java client off from work that is still open. An error event therefore earns a printed notice and continued streaming. A terminated status calls for the opposite response, which is to exit the loop. The Anthropic Java SDK's beta event type tells the two apart with `isSessionError()` for the first case and `isSessionStatusTerminated()` for the second.

```java
for (var event : stream) { // direct iteration needs SDK 3.3.0+
    if (event.isSessionError()) {
        System.out.println("\n[Error]");
    } else if (event.isSessionStatusTerminated()) {
        break;
    }
}
```